Before sending a hand-written JSON schema to Claude through `output_config.format` or on a tool with `strict: true`, walk through each object in it: the top level, objects held in properties, and objects inside arrays. Each one has to be closed to keys that it doesn't declare. The Claude API's structured outputs feature expresses that rule as `additionalProperties: false`, required for all objects. A value of `true`, or any other value besides `false`, is unsupported.